# Why a schema is not a safe place for protected health information

Claude's structured outputs are eligible for HIPAA readiness, and that eligibility comes with one firm rule: protected health information (PHI) must not be written into a JSON schema definition. The reason lies in how the Claude API handles a schema.

Structured outputs constrain Claude to a schema, either for its response (JSON outputs, through `output_config.format`) or for tool calls (strict tool use, through `strict: true` on a tool). The API compiles the schema into a grammar and caches it for optimization. This cache is separate from message content, and an entry can remain for up to 24 hours after the schema was last used. Cached schemas do not receive the PHI protections that apply to prompts and responses.

Four parts of a schema are ruled out as carriers of PHI:

| Schema element | PHI allowed? |
| --- | --- |
| Property names | No |
| `enum` values | No |
| `const` values | No |
| `pattern` regular expressions | No |

Message content is the only proper location. PHI in a prompt or in Claude's response is covered by HIPAA safeguards, so the schema should describe the shape of the answer while the messages hold the data.

The schema cache also explains why zero data retention (ZDR) eligibility for structured outputs on `/v1/messages` is qualified. Prompts and outputs are processed under ZDR and are not kept once the API has responded, while the schema alone is cached. Strict tool use is treated identically because it shares the grammar pipeline. Restrictions apply to Covered Models, and content can be retained where a model's own data retention requirements apply, where the law requires it, or where it is needed to combat misuse.